**Turning coding sessions off for non-technical staff**

A publishing house gives its editors Claude Desktop through a third-party (3P) deployment. The administrator wants them to have no coding sessions at all, and wants anyone who tries to get a clear explanation instead of a prompt to try again.

Setting `isClaudeCodeForDesktopEnabled` to `false` does this. Claude Desktop v1.44121.1 (2026-09-02) changed what that value means in 3P deployments. The app no longer starts Code sessions even if asked directly. Preview no longer scans projects for a dev server, and the computer is no longer offered for Remote Control.

If an editor requests a Code session anyway, the app shows "Code sessions are turned off by your organization" in place of a retry prompt, so the help desk can recognize the message as intended policy.